**Q: Which files does a /math-proof:solo run leave behind?**

Three, all inside the run directory, which the skill calls DIR:

- `DIR/problem.md` holds the problem and is treated as its authoritative text.
- `DIR/notes.md` holds Claude's working notes.
- `DIR/proof.md` is the deliverable.

How problem.md gets filled on a fresh run depends on how you supplied the problem. A problem file is copied there byte for byte with `cp`. A problem typed after the command is written out exactly as given, with nothing added, removed or reworded. The skill, from the math-proof plugin in Anthropic's claude-plugins-official repository, then has Claude read problem.md in full.